Priya builds an internal support agent with the Claude Agent SDK. Her repository holds one bundle of ticket-triage skills, and a second bundle of shared writing skills lives outside the repository. She has been copying the shared folder into each project by hand.

Both bundles are plugins, directories that add skills, agents, hooks, or MCP servers to a session, and the SDK can load several from different locations at once. She lists one entry per plugin in the `plugins` option, each with its own `path` and with `type` set to `"local"`, the only value the SDK accepts. In Python:

```python
from claude_agent_sdk import ClaudeAgentOptions

options = ClaudeAgentOptions(
    plugins=[
        {"type": "local", "path": "./triage-plugin"},
        {"type": "local", "path": "/home/priya/plugins/writing-plugin"},
    ]
)
```

The relative path resolves against the `cwd` option, while the absolute one is a full file system path. Each must point at its plugin's root directory.